**Text blocks in a web search response**

The `text` blocks in a Messages API response hold Claude's written answer, and with the web search tool there can be several of them. The searches sit in between those blocks. Any single block may therefore contain only a portion of the reply. The developer's code should join every text block in the response to get the whole answer.